**Troubleshooting Excel generation with Claude's `xlsx` skill in Python**

These entries apply to code modeled on the Claude Cookbook's financial Skills notebook, which needs Anthropic SDK 2.0.0 or later and sets `claude-sonnet-5-5` as its model.

*The call seems to hang.* The notebook expects 1-2 minutes for its portfolio workbook, so a wait of that length is normal. That estimate is for a focused file of two sheets, "Portfolio Overview" and "Sector Analysis & Risk", which the notebook calls optimized for the Skills API. Its guidance is that 2-3 sheets per workbook works reliably and generates quickly.

*It is unclear whether the file arrived.* Inspect the download results, the second value that the notebook's `create_skills_message` helper returns, using its `file_utils` function and a guard:

```python
print_download_summary(results)
if len(results) > 0 and results[0]["success"]:
    print("Portfolio analysis Excel created successfully!")
```

*The workbook lacks the real holdings.* The notebook puts its data directly in the f-string prompt. A DataFrame becomes text with `portfolio_df[["ticker", "shares", "market_value"]].head(10).to_string()`, which limits it to ten rows, and a dictionary becomes text with `json.dumps(sector_allocation, indent=2)`.

*The workbook and the slide deck show different figures.* Compute or read summary numbers in Python and insert them, already formatted, into both prompts from the same objects:

```python
summary = f"""
- Total portfolio value: ${portfolio_data["total_value"]:,.2f}
- Total unrealized gain: ${portfolio_df["unrealized_gain"].sum():,.2f}
- Sharpe Ratio: {portfolio_data["performance_metrics"]["sharpe_ratio"]:.2f}
"""
```

The notebook handles returns, beta and the five largest holdings (`portfolio_df.nlargest(5, "market_value")`) in Python too.